Late on a Thursday, Jun is finishing a donation page for an animal shelter, running it on her laptop before launch. She wants her coding agent to look over the page, find whatever would block disabled visitors, and keep fixing until nothing is left. She has Deque's Axe Accessibility plugin from the Claude marketplace but is unsure how to phrase the request.

The plugin's `mcp-audit` skill is meant for this kind of ask. Its description lists example phrasings: "audit accessibility", "fix all a11y issues on this page", "run the accessibility loop", "remediate accessibility until clean" and "scan and fix localhost". Here a11y is shorthand for accessibility, and localhost is the address of a site running on one's own machine. Since Jun's page is local, "scan and fix localhost" fits, and "remediate accessibility until clean" matches her wish to continue until no issues remain.